**Can I use Claude's old look on my laptop and keep the new menu on my iPad?**

I figured the layout was a per-device setting, so I switched back on the laptop. Now the iPad has changed too.

**Answer:** That is expected, because the setting follows your account. Claude saves your layout choice and sidebar setup to the account, so leaving the new look (the beta layout on Free, Pro, Max, and Ultra plans) also switches your other devices back, iPhone and iPad included. Returning works per browser. Click your initials or name in the lower left corner to open the account menu, then select "Try the new look," and repeat this in each browser where you switched back.